`@anthropic-ai/sdk/helpers/zod` is the module of the Claude TypeScript SDK that exports `zodOutputFormat`. That function wraps a Zod schema so it can be used for structured outputs, the feature that makes Claude answer in JSON matching a schema. Put the wrapped schema in `output_config.format` and send the request with `client.messages.parse()`.

```typescript
import { z } from "zod";
import { zodOutputFormat } from "@anthropic-ai/sdk/helpers/zod";

const TicketSchema = z.object({ summary: z.string(), urgent: z.boolean() });

const client = new Anthropic();
const response = await client.messages.parse({
  model: "claude-opus-5-6",
  max_tokens: 1024,
  messages: [{ role: "user", content: "Summarize: checkout is down for everyone." }],
  output_config: { format: zodOutputFormat(TicketSchema) }
});
```